A backend developer who spends most of the day in Claude Code keeps switching to a browser to look up what a table holds in the company's catalog of data assets. That catalog runs on Atlan, and she wonders whether she can ask about it from the place where she already works.

She can, with the Atlan plugin listed in the Claude plugin marketplace. Atlan is a data catalog plugin for Claude Code. It connects Claude Code to her organization's Atlan catalog so that she can search, explore, govern and manage data assets by typing ordinary sentences. To start, she installs the plugin, signs in by running `/mcp` in Claude Code, and then writes a request such as "Search for all tables related to customer revenue".